Every dispute opened on Stripe or PayPal during the reporting window goes on the watch list of Anthropic's business-pulse skill, with no threshold to meet. Other risks have one: 200 in the business's currency, which a failed or pending payment on PayPal, Square or Stripe must exceed; 3 days, beyond which a sent but unsigned DocuSign envelope counts as stale; and 5 Expensify expenses without receipts in the window, at or above which missing receipts are piling up. These triggers belong to the risks scan in the Small Business plugin's skill.